A head of product at a logistics firm notices that good ideas from operations and engineering staff rarely reach the design review, because only designers can show a concept on screen. She wonders whether an AI tool would merely make her designers faster or would also let other people take part.

Anthropic's case study on Figma argues for the second effect as well. Beyond individual productivity, it says, Claude democratizes who can contribute to product development. Figma product manager Alex Mullans put it this way: "Everyone across the organization can contribute more effectively to the design process."

The reason given is that Claude lowers technical barriers. In Figma Make, Figma's Claude-powered tool for building interactive prototypes or apps, a person describes an idea in a prompt or starts from an existing Figma design, with no code to write. Non-designers can therefore visualize their ideas.